**Our security team reviews each Agent Skill, but how do we know the files that get deployed are the same ones they approved?**

Use checksums. Compute a checksum of each Skill once it has been reviewed, then verify that checksum at deployment time. A mismatch means that `SKILL.md` or a bundled file differs from what the reviewers saw.

Add signed commits in the Git repository that stores your Skill directories. Signing ensures provenance, the record of where a change came from. Together these two practices form integrity verification for Agent Skills used with Claude: the checksum covers the content being deployed, and the signature covers its origin. Every update requires a fresh full security review, so each newly reviewed version gets its own checksum.